To see which documents reached the estate platform during the period under review, an advisor's prep needs a list limited to that period. Claude is instructed to get it from the platform's document inventory (Wealth.com's, for example), taking the uploads that fall inside the review window and noting the type and dates of every one, as the platform reports them. The step is part of the estate and tax data gathering in the `/pre-meeting` skill of Anthropic's Claude for Financial Advisors plugin.